Giving Claude vector search over a codebase through an MCP server is the job of Ory Corp's Lumen plugin. The embeddings behind that search come from Ollama or LM Studio, and the codebase index is built by Go AST parsing, where AST stands for abstract syntax tree. This is how the plugin's listing in the Claude marketplace describes its design.